Data residency on Claude Platform is the group of geographic controls for choosing where model inference runs and where data is stored. Its per-request control is the `inference_geo` parameter, which takes `"global"` or `"us"`. Support is limited to select models, so a developer should confirm that the chosen model is covered before depending on it. The feature is eligible for zero data retention, with restrictions for Covered Models, and it is also eligible for HIPAA readiness.